**Giving Claude Code the real thing instead of a description**

A developer holding an error log, a design mockup or a source file should pass it to Claude Code directly and skip the paraphrase. The method depends on the material. Output from a shell command goes in through a pipe:

```bash
cat error.log | claude -p "what's going on here"
```

For a visual, such as a design or an error on screen, the screenshot is pasted into the prompt. To bring a file's contents into the message, the tool is the `@` character, typed ahead of the file's path.